As a `stop_reason` value, `max_tokens` shares its name with the request parameter behind it. A Claude API Messages response with `stop_reason: "max_tokens"` means the output reached the `max_tokens` limit set in the request, so generation ended there and not at a natural finish. Two remedies apply: increase `max_tokens`, or use streaming. A TypeScript check looks like this:

```typescript
if (response.stop_reason === "max_tokens") {
  console.warn("Output hit max_tokens: increase it or use streaming");
}
```